When not even a list request for organization webhook endpoints (Claude API beta) is allowed with an access token, look at the token's workspace. Scoping to any workspace besides the organization's default workspace blocks every management request, even though the token carries the `org:admin` scope. Alternatives include an `org:admin` token without that scoping, or a personal or service account key scoped to the organization; with those, the account's organization role determines what is permitted.